**I like writing crypto code. Can I skip straight to a custom verifier?**

*My OIDC library and Sign in with Claude disagree on the ID token algorithm. Writing my own signature check sounds like the cleanest way out.*

A custom verifier is the last of three fixes in the Sign in with Claude beta, and you take the first that fits:

1. **Set the library or service to ES256** when it expects RS256 but can verify ES256.
2. **Switch the app to RS256** in the Claude Console when the library or service can't verify ES256.
3. **Verify the signature yourself** when no library selects the key for you.

Since you have a library, check whether it can verify ES256. The same ordered list applies to developers with no library, who end up at the third option.